**Encoding an API security standard for Claude Code**

To have Claude Code apply a security standard during endpoint work, state the triggering situations in a skill's frontmatter:

```markdown
---
name: secure-api-review
description: Apply the API security standard. Use whenever creating or
  modifying an external-facing endpoint, reviewing API code, or
  generating an OpenAPI spec.
---
```

Below it, the body lists numbered rules covering authentication, input validation, audit, and data classification. It ends by telling Claude to run `scripts/check-endpoints.sh` and include the output in its summary. Claude Academy's version of this example lives at `.claude/skills/secure-api-review/SKILL.md`.